Staff at an interior design studio complain that their largest mood boards bounce when uploaded to Claude, and the developer is tempted to wave big documents through. The setting involved is **Files over the limit**, under the beta **Check files** switch in Inference hooks, the Claude Enterprise feature that gets verdicts from an organization's AI security server.

It governs covered files above **Largest file size (MB)**. **Block (default)** refuses them, except in shadow mode, where nothing is blocked on a deny, or when they fall outside the rollout percentage. **Allow with no check** passes them with no file frame, so the server receives no file check for them.

That second choice opens a bypass, because any member can skip the check by enlarging a file past the limit. If the studio's limit is below 30, raising it is an alternative.